**Missing console or network entries in browser use**

If a console message logged early in a tab's life, or a request the page sent before the automation connected, never reaches Claude, the attachment time explains it. In the Claude API's browser use tool, declared as `browser_toolset_20260801`, the browser belongs to the developer, so visibility begins when the developer's automation attaches to a tab and extends only to what that automation can record. The two members subject to this limit are `read_console` and `read_network`.